**Both problems at once: our CA is revoked and there's a stray token. Which path?**

*Comparing the engineer's list with our Claude Enterprise MCP tunnel's page, I found two things. Our certificate authority shows as revoked, and there's a token that no host uses and no Owner recognizes. Do I run both procedures?*

Follow only the first case that applies. The cases are ordered:

1. A certificate or token is unknown: respond to a compromised MCP tunnel.
2. Your own certificate authority (CA) was revoked: have it replaced.

Your stray token matches the first case, so it wins. Revoke the token and respond to the compromise. The revoked-CA path is for tunnels where nothing is unknown.